**Q: Coming from hyperparameter tuning, I'd normally test all permutations of settings. Is that how latency optimization on the Claude API is measured too?**

No. Crossing every latency lever (any setting or change that can affect the wait) with every other lever is unaffordable on any real eval. For that reason, the measured latency search for a Claude API workload goes in stages, and it runs those stages separately for each workload.

Only part of the space is swept jointly. Caching is measured first, and then model, effort and thinking are swept together. Every remaining change is measured once, and sets of those changes are then tried together only on the best setups from the sweep.